**Q: Hi! My browser agent's uploads keep getting refused and download paths don't show up. Did I forget a setting?**

Probably `filePolicy`. In the beta browser toolset (`browser_toolset_20260801`) of the Anthropic TypeScript SDK, leaving that option unset means uploads are refused and download paths stay hidden. It accepts a `BetaFilePolicy`, for example `BetaNodeFilePolicy`. The SDK runs it on `file_upload`, and an exception thrown from the policy refuses the call.

Also check that `file_upload` itself is on: it stays off when `configs` is unset, and it cannot be enabled without a `confirm` callback. Think before enabling it, since `file_upload` lets the page the model is browsing read files from the browser host.